To show one metric summed across two dimensions as a colored grid, the data must first be reshaped into rows and columns. A `pivot_table` call with `aggfunc='sum'` does that reshaping. A `sns.heatmap` call on a 10×8 figure then prints each total in its cell (`annot=True`, format `',.0f'`), shades cells with `YlOrRd` and separates them with 0.5-wide lines. This recipe is the heatmap pattern of the data-visualization skill in Anthropic's Data Analyst plugin, kept in anthropics/knowledge-work-plugins.

```python
fig, ax = plt.subplots(figsize=(10, 8))
pivot = df.pivot_table(index='row_dim', columns='col_dim', values='metric', aggfunc='sum')
sns.heatmap(pivot, annot=True, fmt=',.0f', cmap='YlOrRd',
            linewidths=0.5, ax=ax, cbar_kws={'label': 'Metric Value'})
plt.savefig('heatmap.png', dpi=150, bbox_inches='tight')
```